**Rollout runbook: tool result clearing in three stages**

This runbook adds tool result clearing, a beta context editing strategy on the Claude API, to a Python agent. The strategy removes the oldest tool results once the context passes a threshold.

**Stage 1: enable it with defaults.** Two arguments switch it on. Because the edit names only its `type`, every other option uses its default value.

```python
import anthropic

client = anthropic.Anthropic()

response = client.beta.messages.create(
    model="claude-opus-5-6",
    max_tokens=4096,
    messages=[{"role": "user", "content": "Find recent news on battery recycling"}],
    tools=[{"type": "web_search_20250305", "name": "web_search"}],
    betas=["context-management-2025-06-27"],
    context_management={"edits": [{"type": "clear_tool_uses_20250919"}]},
)
```

**Stage 2: set the threshold and the survivors.** Both settings are objects that pair a `type` with a `value`, so a bare number is the wrong shape.

```python
edit = {
    "type": "clear_tool_uses_20250919",
    "trigger": {"type": "input_tokens", "value": 30000},
    "keep": {"type": "tool_uses", "value": 3},
}
```

Placed in the `edits` list, this entry begins clearing when the prompt exceeds 30,000 input tokens and leaves 3 tool uses in place afterward. A call to an async tool that you answered with `status: "running"` is an exception: it is never cleared and does not count for `keep`.

**Stage 3: account for prompt caching.** If the agent caches its prompts, every clearing event invalidates the cached prefixes and brings cache write costs. The requests that follow can reuse the prefix that was newly cached. Add the `clear_at_least` parameter to set a minimum number of tokens removed per event, which makes each invalidation worth its price.